**Reply to a colleague: "Can our Managed Agents use Microsoft Foundry?"**

You asked whether moving to self-hosted sandboxes would let our Claude Managed Agents send their model calls to Microsoft Foundry. It would not. With self-hosted sandboxes, the only part that comes to us is the set of isolated workspaces in which an agent's tools run. Anthropic keeps the service and the model.

The option that fits is self-hosted Managed Agents. It goes one step further and hands us the service too: the API, the agent loop, and the storage for agents, sessions and session history. Of the three hosting options (cloud sandboxes, self-hosted sandboxes, self-hosted Managed Agents), it is the only one in which the model may run at a provider that we pick instead of at Anthropic.

Our server would send each model call to the inference provider that we configure. Left at its default, that is the Claude API. The other destinations are Microsoft Foundry, Amazon Bedrock, Claude Models on Google Cloud (Google managed) and a model gateway of our own.

Here is what we would be agreeing to:

- Running and securing a server, its database and our sandboxes.
- Installing each release ourselves.
- Going without the features that exist only on the service that Anthropic hosts. We should read through those differences before we commit.

We can put the deployment in a cloud account or in an on-premise data center. Access has to be requested from our Anthropic account team, so that request is the first move if you want to proceed. Your newer teammates do not have to try Anthropic's hosted service beforehand. The working pattern is to define an agent, start a session and exchange events with Claude while it works autonomously.